A freelance developer is prototyping a portfolio tracker and has no budget yet. She wants to try pulling market data into Claude at no cost and to know what paying later would add.

For the Twelve Data connector for Claude, the starting point is a free API key, the credential that identifies her account, available at twelvedata.com. That lets her begin without a paid plan. Paid plans unlock three things: higher rate limits (how many requests are allowed in a period), real-time data, and premium datasets. The premium datasets include extended fundamentals and global exchange coverage. In practice she can get the free key, add Twelve Data to Claude from its marketplace listing, and move to a paid plan if her tracker needs live prices, more requests, deeper company data or wider exchange coverage.